**Beginner question: I want a "here's what Claude is working on" panel in my C# app after switching from Claude Sonnet 5 to Claude Opus 5.6. What do I ask the API for?**

Ask for summaries with the `Display` setting. C# and Go spell it that way, Ruby uses `display_`, and elsewhere it is `display`. Use it whenever you show users the model's thinking or the text between tool calls.

With or without the panel, your Messages API code must handle thinking blocks in every Claude Opus 5.6 response and budget for their tokens, which count toward `MaxTokens` (`max_tokens`). These steps apply when migrating from Claude Opus 5, 4.8, 4.7, 4.6, 4.5, 4.1, Claude Sonnet 5.5, or Claude Sonnet 5.